**Making a tree-shaped schema callable from Claude's code**

*Our tool takes nested input defined with a recursive `$ref`. We need Claude to call it programmatically, so direct-only won't do. How should we rewrite it?*

Remove the reference cycle from `input_schema`. Programmatic tool calling on the Claude API (tools called from code, with code execution version `code_execution_20260120` or later) rejects recursive schemas with `Circular $ref detected`. Two rewrites avoid that.

One is to unroll the recursion to a fixed depth and use the innermost level's `description` to describe any deeper nesting. The other is to swap the recursive property for a plain object and explain its expected shape in words:

```json
{
  "type": "object",
  "description": "A nested node with the same fields as its parent."
}
```